Section 8, "Notification", of the Individual Contributor License Agreement v2.2 for the claude-tag-plugins GitHub project binds contributors to report changes affecting their representations. Each contributor agrees to notify Anthropic, PBC of any facts or circumstances they become aware of that would make those representations inaccurate in any respect. The representations are statements made in the agreement, such as being legally entitled to grant its license and each Contribution being the contributor's original creation.